A Fable limit reset, offered on eligible paid Claude plans for the Claude Fable 5.2 launch, acts on two limits. On the weekly limit, it gives back the usage spent on Fable models (Fable 5.2, Fable 5.1, and Fable 5) and leaves usage of other Claude models where it is. If the account has a five-hour limit, it refills the whole five-hour window, including usage on other models. A user at 80% of the weekly limit, with 50% on Fable models and 30% on others, returns to 30% after the reset.